During a design review, a structural analyst points at a mass figure in the comparison table and asks where it came from, and whether someone recalculated it after the variants were generated.

Step 2 of the `trade-study-report` skill in Claude for Manufacturing is written to answer that. It maps each analysis result to its criterion and option, citing the source document for every score. When the source is the variant manifest from the `design-space-explore` skill, which records each design variant, scores are read from two fields on the variant: `properties` and `analysis_results`.

Two prohibitions apply. The skill tells Claude never to re-derive a number the manifest already computed, and never to re-run an analysis the skill doesn't perform. Under those rules, a mass the manifest computed is carried over as recorded, and the analyst can follow the citation back to check it.